`identity_token_provider` is the `WorkloadIdentityCredentials` argument in the Anthropic Python SDK that receives a token provider: a function returning the JWT-SVID, Idira Secure Workload Access (SWA)'s short-lived identity token, as a string. The credentials object also takes the Workload Identity Federation rule, organization, service account, and workspace IDs, and is passed to the client as `credentials`.

```python
import os
import anthropic
from anthropic import WorkloadIdentityCredentials
from spiffe import JwtSource  # pip install spiffe

jwt_source = JwtSource()


def fetch_jwt_svid() -> str:
    return jwt_source.fetch_svid(audience={"https://api.anthropic.com"}).token


client = anthropic.Anthropic(
    credentials=WorkloadIdentityCredentials(
        identity_token_provider=fetch_jwt_svid,
        federation_rule_id=os.environ["ANTHROPIC_FEDERATION_RULE_ID"],
        organization_id=os.environ["ANTHROPIC_ORGANIZATION_ID"],
        service_account_id=os.environ["ANTHROPIC_SERVICE_ACCOUNT_ID"],
        workspace_id=os.environ.get("ANTHROPIC_WORKSPACE_ID"),
    ),
)
```